Claude Platform on AWS, which Anthropic operates and customers reach through their AWS account, adds several capabilities for integrations that migrate from Amazon Bedrock. Agent Skills generate documents in PowerPoint, Excel, Word, and PDF formats. Code execution runs in a sandbox that Anthropic manages. The Claude Console shows quotas and usage analytics. Support comes directly from Anthropic.